**What else is my Agent Skill competing with for tokens?**

*Long chat, big system prompt, several Skills. Who shares the room?*

All of them. A Skill occupies the same context window as everything else Claude needs, including:

- the system prompt
- the conversation history
- the metadata (name and description) of other Skills
- the user's actual request

Think of the context window as a public good: it is shared by all of these parts, so space that one Agent Skill takes up with padding is space the others cannot use. That sharing is the reason to keep Skill content concise. In your setup, the long chat, the system prompt and the other Skills' metadata already draw on the window, and the text of your Skill draws on that same window.